**Is there a built-in way for a Claude Managed Agents session to ask a different model for input while it's still working on my request? I'd rather not write a custom tool that calls the API a second time.**

Yes, and the feature is called the advisor. An advisor is a model that the session can consult mid-turn, meaning partway through handling a message. You configure it on the agent, the persisted config that your sessions reference, inside the `multiagent` setting:

```
advisor: {type: "enabled", model}
```

Here `model` stands for the model you want the session to consult. If the agent already exists, add the setting with `POST /v1/agents/{id}` instead of creating a new agent. For an agent managed with `ant apply`, edit its file and re-run, because an update made outside the files makes the next `ant apply` refuse to run.